Wanting to be thorough, Tomasz copied every automated account from his monorepo's pull request history into one list, hoping that Claude would repair failing checks for all of them. One of the entries was Claude's own account.

That entry has to go. PR Steward, the Claude feature that attempts fixes on pull requests, reads the bots it may work for from `bot_authors` in `.claude/skills/steward/SKILL.md`, and it rejects the whole list if `claude[bot]` is included. The other entries are rejected along with it.

A repository on github.com can list up to 20 bots. A bot here means another service's account whose login ends in `[bot]`, such as `renovate[bot]` or `dependabot[bot]`. Tomasz should also drop any mirror or import bot whose pull requests carry outside contributors' commits, because listed bots need the same trust as a teammate with write access.